# Interactive learning tools as Claude artifacts

Claude can turn a written request into a tool that a learner operates directly. The subject might be anatomy, chemistry diagrams or a historical timeline. How sophisticated the tool turns out depends on how precisely the prompt describes it.

## The prompt as a design brief

A useful prompt answers four questions, much as a brief handed to a designer would:

- What are you learning?
- How do you want to interact with the material?
- Where does the data come from?
- What aesthetic standard should the result meet?

An anatomy student, for example, might name an npm package of anatomical illustrations as the data, ask for tabbed information panels and sound feedback as the interaction, and set the look as a premium medical reference with warm colors and serif headings. A first prompt does not need this much detail. It can describe only the desired experience, and technical constraints can be folded in as the person discovers what trips up the build.

## Where the result appears

Claude delivers this kind of work as an artifact, which is a standalone, interactive output that Claude creates in a dedicated window alongside the conversation. A person who asks for an interactive tool typically gets an artifact automatically, already rendered and ready to use.

In the anatomy explorer use case from Claude Academy, the artifact is a fully functional React application. It carries the visual design, interaction patterns and educational content that the prompt specified, and it can be used immediately in the artifact viewer.